**Q: I deleted the solutions folder from the repo before giving it to my Claude API agent for an eval. Is the answer key safe now?**

Not necessarily. Leftover commit history can still hold those files. The ground truth (the expected answers) can reach the model under test by any of these routes:

- a file in the sandbox
- a checked-out repo
- leftover commit history
- a grader prompt the model can see
- the open web, if the model has search

Close each one structurally, so that the answers simply aren't reachable from the agent's environment. Adding "don't look" to the prompt is no defence, since the information stays available.